**Quick sanity check, please! The message reads "No Claude Platform organization was found for this account", but I can promise it exists, since I made it during this same coffee break. Did I break something?**

Probably not. **Refresh** on a linked cloud account in the Verification Portal may not find a Claude Platform organization right after it is created, and that message is what appears. Give it a few minutes, and then click **Refresh** again.

That fix depends on timing: it applies only when the organization was created recently, as yours was. For an organization that has existed for a while, waiting isn't the stated remedy. If you still need help, contact your Anthropic account team or Anthropic support with your organization's name, the account's ID, and the exact message.